Ngozi, an operations coordinator, turned on the setting that lets Claude control her mouse and keyboard. She asked for some figures from her email and was puzzled that the cursor never moved. Later, a request involving her company's internal ordering program did move it, slowly.

Both results fit how the Claude desktop app picks a route. Claude usually tries a connector first, which is a link to a tool like email or a CRM. Next it tries the built-in browser, the browser panel inside the app. It turns to computer use (beta), which works through the screen, mouse and keyboard, when neither fits, because clicking through one step at a time is the slowest of the three.

Computer use suits installed software with no connector, such as an accounting program, a design tool or an internal company app. It also suits work that moves between apps, like taking figures from one program into another.